The floor layout contract in Anthropic's claude-for-manufacturing plugin (`floor-layout.md`) exists so that a floor plan has to be supplied only once. A plant manager gives Claude the plan a single time. After that, every later report, including one produced in a new task, draws each machine's figures at the spot where the machine sits, and nobody has to upload the plan again.